"Which contacts have no email or phone?" is the kind of question that exposes gaps in a GoHighLevel list, where a name, city or owner can also be absent. In MakeBox AI's Claude plugin Contact Manager for GoHighLevel, one skill locates records with missing or broken data and, after approval, enters the values supplied by the person. That skill is `fill-empty-fields`.